The MCP Apps specification is the technical specification of MCP Apps, the Model Context Protocol (MCP) extension for building interactive UI applications, and it is written for implementers. It is kept in the `modelcontextprotocol/ext-apps` GitHub repository at the path `specification/2026-01-26/apps.mdx` on the `main` branch. The direct link is https://github.com/modelcontextprotocol/ext-apps/blob/main/specification/2026-01-26/apps.mdx.